A plot of orders per region, drawn by a remote Model Context Protocol (MCP) server, can be requested in Python with the call below. Swap in the URL and token of a server that can draw charts and that you trust, because its images can contain text meant to steer Claude. The server's `name` and the toolset's `mcp_server_name` must match. The method is the Anthropic SDK's `client.beta.messages.create`, using the MCP connector (beta).

```python
import anthropic

server = {
    "type": "url",
    "url": "https://example-server.modelcontextprotocol.io/sse",
    "name": "example-mcp",
    "authorization_token": "YOUR_TOKEN",
}
client = anthropic.Anthropic()
response = client.beta.messages.create(
    model="claude-opus-5-6",
    max_tokens=4096,
    betas=["mcp-client-2026-11-21"],
    mcp_servers=[server],
    tools=[{"type": "mcp_toolset", "mcp_server_name": "example-mcp"}],
    messages=[{"role": "user", "content": "Chart orders per region."}],
)
print(response)
```